**Q: Zoom Video SDK, React. Which hook joins the call, and what's the argument order?**

Use `useSession` from `@zoom/videosdk-react`. The React Hooks reference in the Zoom plugin for Claude says it manages the complete lifecycle of a Zoom video session. Its arguments are positional, in this order:

1. `topic`, the session topic or ID
2. `token`, the JWT authentication token
3. `userName`, the display name
4. `sessionPassword`, which is optional
5. `sessionIdleTimeoutMins`, an optional idle timeout
6. an options object

To pass options without a password or custom timeout, fill those two slots with `undefined`:

```tsx
const { isInSession, isLoading, isError, error } = useSession(
  topic,
  token,
  userName,
  undefined, // no password
  undefined, // default idle timeout
  {
    disableVideo: false,
    disableAudio: false,
  }
);
```